**Still on the 4.5 generation (Opus, Sonnet, Haiku). What thinking options do we have?**

Manual extended thinking is the only one. It is the legacy mechanism, written as `thinking: {"type": "enabled", "budget_tokens": N}`, where `budget_tokens` is a target for thinking tokens. Adaptive thinking isn't supported on these three models. Thinking is also off by default, so each of them thinks only when the request sets `thinking`.

Availability differs across the group:

- Claude Opus 4.5 (`claude-opus-4-5-20251101`) is deprecated on Anthropic-operated platforms.
- Claude Sonnet 4.5 is retired, except on Amazon Bedrock (`bedrock-runtime`).
- Claude Haiku 4.5 is called with the ID `claude-haiku-4-5-20251001`.

Keep `budget_tokens` below `max_tokens` so that the response has room, unless you use interleaved thinking.